`friendly-tone` seemed like a sensible folder name for the second version of a library's book-recommendation bot. After both versions were scored, though, the top of the report read "1 variant".

The full eval report viewer in the claude-api skill, built with `build-report.mjs`, recognizes variant directories by name. It accepts `baseline` and `v<N>`, where N is a number, as in `v1` or `v2`. A directory named anything else is skipped silently, with no warning, so the sign to look for is a header count lower than expected. Baseline plus one variant should give two.

The repair takes two steps. The developer renames `friendly-tone` to `v1`, then runs the report builder again on `.claude/hillclimb/<flow>/`. Comparing the header's variant count with the number of versions run should be part of every check of `report.html`.